A platform engineer at an online retailer sends an administrative request that makes several changes, and it fails with HTTP status 503. He doesn't know whether nothing, everything or only part of it took effect, and he worries that resending would apply the finished parts twice.

When the Claude API returns the Organization error `change_outcome_unknown`, some of the request's changes may have been saved and others not. The fix is to send the same request again to finish it. Changes that were already saved aren't repeated, so the duplication he fears doesn't occur.

His retry logic can detect the case through the code `change_outcome_unknown`, which also appears in the `ChangeOutcomeUnknownErrorDetails` object under `details`, and respond by resending the identical request.